The account team is the contact for a Claude Platform vendor that lacks a Legacy ZDR arrangement, one of the prerequisites for letting its customers (end customers) apply to Anthropic for zero data retention (ZDR). The arrangement must belong to the organization that serves end customers. The vendor also needs an admin who can accept the Platform Zero Data Retention terms in the Verification Portal.